**I'm new to this. Where's the signup button for running Claude Managed Agents on our own infrastructure?**

Access to self-hosted Claude Managed Agents goes through your Anthropic account team, so contact them and request it. Check first whether you need to ask at all: you may already belong to a Claude Console organization that has been given access. In that case, sign in to the Claude Console at https://platform.claude.com and switch to that organization. If none of your organizations has access, the account team is the route for requesting it.